Consider a Go tool that receives meeting notes as plain text, manuals as links to PDFs, and invoices as PDF bytes that it encodes to base64. One function turns each of them into a document block for the Claude API, and only the source struct varies:

```go
notes := anthropic.NewDocumentBlock(anthropic.PlainTextSourceParam{Data: "..."})
manual := anthropic.NewDocumentBlock(anthropic.URLPDFSourceParam{URL: "https://..."})
invoice := anthropic.NewDocumentBlock(anthropic.Base64PDFSourceParam{Data: b64})
```

This works because the Anthropic Go SDK's `anthropic.NewDocumentBlock` is generic over the source type.